A yoga instructor promoting a retreat has a landing page, an email and a blog post. She put the booking link at the very top of all three and is asking herself whether that position suits each one.

The `content-creation` skill in Anthropic's marketing plugin, from the knowledge-work-plugins GitHub repository, places the call to action, the prompt asking a reader to act, differently by format. On landing pages it belongs above the fold, in the part visible on arrival, so that users do not have to scroll to act. In emails it comes after value has been established, and not in the first sentence. In blog posts it goes at the end, after the writer has earned the reader's trust.

Her landing page therefore already matches the guidance. The email link should move below her description of the retreat's value, and the blog link should move to the close.